**Does a "golden answer" have to match the output word for word?**

My Claude task produces free-form text, so no response will ever be identical to my reference. I figure golden answers are useless for me. Right?

No, exact matching is only one of two uses. A golden answer is the reference that an eval compares the model's output against, and the Claude Cookbook recipe "Building evals" (March 3, 2024) allows it to take either form. It can be a mandatory exact match, like "0" for the number of legs on a snake. It can also be an example of a perfect answer, meant to give a grader a point of comparison on which to base the score. That second form suits your free-form task.